**Getting schema-matching JSON back from a Python agent**

An application that parses an agent's answer in code needs the answer to follow a known shape. From release 0.1.7 of the Python Claude Agent SDK, agents could return JSON that was validated and that matched the developer's own schema. This capability is called structured outputs.